**Q: I assumed the lessons on resources and prompts would be grouped with the server material in Claude Academy's "Introduction to Model Context Protocol" course, but I only see tools and the inspector there. Were they left out?**

They are in the course, but under a different part. Resources and prompts appear in "Connecting with MCP clients", the third part of the course on Model Context Protocol (MCP). That part has five lessons, in this order:

1. "Implementing a client"
2. "Defining resources"
3. "Accessing resources"
4. "Defining prompts"
5. "Prompts in the client"

With five lessons, it has the most lessons of any part. Resources get two lessons and prompts get two, all after the lesson on implementing a client.